**Pointing a plugin at your server without exposing keys**

Installing a Claude plugin hands the installer all of the plugin's files, so an API key or other secret written into the server configuration would go to every user. Keep secrets out and give the remote MCP server's address. That address belongs in `.mcp.json` at the plugin root, as an entry under `mcpServers` with a `type` and a `url`:

```json
{
  "mcpServers": {
    "expenses": {
      "type": "http",
      "url": "https://mcp.example.com/mcp"
    }
  }
}
```